"Where is the answer string?" wonders a developer who has just dumped a Claude API response in a PHP home-renovation estimator. She expected one field of prose to save beside each quote and found a list of objects.

That list is the output. The Anthropic PHP SDK puts what Claude produced in `$message->content`, an array of content blocks, and one array can mix block types. A `TextBlock` carries written text, a `ToolUseBlock` belongs to tool use, and a `ThinkingBlock` holds extended thinking. Code should therefore treat `content` as a sequence to inspect block by block. To store the prose, she collects the text blocks and skips the rest:

```php
$estimateNote = '';
foreach ($message->content as $block) {
    if ($block->type === 'text') {
        $estimateNote .= $block->text;
    }
}
```

The type check matters because reading `->text` on `content[0]` throws when that block is not a `TextBlock`.